**Q: Isn't `pyright` a read-only command in Claude Code? I got a permission prompt for it and figured it was a bug.**

The prompt is intended. Claude Code 2.1.290 stopped treating `pyright` as a read-only command, so the Bash tool asks for permission before running it. The release tightened Bash permission checks in a second place too: more forms of the `ps` command ask for approval instead of running without asking. If you moved to 2.1.290 and began seeing a prompt for `pyright`, or for a `ps` invocation that used to run silently, that matches the two permission changes listed for this version.